Some uploads have to be judged with no label information at all. A ZIP file or an image covered by the beta file checks of Claude Enterprise Inference hooks still needs an allow or deny verdict from the organization's AI security server. The server works from the remaining fields of the file frame, along with the file's content when the organization has chosen to send it. A labeled document could be inside that ZIP file. For these uploads, where Anthropic reads no Microsoft Purview labels, `sensitivity_labels.type` is `not_applicable`.